# Lookup sheet: from admin label to Compliance API setting name

Admins see labels, while the Compliance API endpoint `GET /v1/compliance/organizations/{organization_id}/settings` returns setting names. This sheet starts from the label.

- "Inline visualizations" is `inline_visualizations_enabled`, which says whether Claude can show interactive charts and diagrams in a conversation.
- "Live Artifacts in Cowork" is `cowork_live_artifacts_enabled`, which says whether members can use and share the pages that Cowork saves on their computer.
- "Let members request connectors" is `connector_requests_enabled`, which says whether members can ask for connectors that the organization lacks.
- "Discoverable", in the list of domains, is `discoverability_enabled`. It says whether people can find the organization by email domain and join or ask to join, and the eligible domains are in `discoverable_domains`.
- "Invite link" is `invite_link_enabled`, which says whether an invite link lets people join.
- "New member approval" is `join_request_auto_approval_enabled`. Read it carefully, because true means that people can join without an admin's approval when a member invites them or when they find the organization.
- "IP allowlist" is `ip_allowlist_enabled`, which says whether access is limited to the addresses in `ip_allowlist_ip_ranges`.
- "Desktop extension allowlist" is `desktop_extension_allowlist_enabled`, which says whether members can install only allowlisted desktop extensions.

Some related settings are easiest to find by name. Sharing skills and plugins with groups is `group_skill_sharing_enabled`. Getting files from connectors is `connector_file_downloads_enabled`, and sending files to them is `connector_file_uploads_enabled`. Directory sync (SCIM) is `directory_sync_enabled`. An OpenTelemetry endpoint set for Cowork monitoring shows up as `cowork_otlp_export_configured`.

The returned values are the enforced state after all policies are applied, so they may differ from what is configured in the admin console.